Election night sends a flood of headline requests from a news app to Claude, and some come back as 429 Too Many Requests. The Java developer starts designing a delay schedule: how long should the app hold off before the next attempt?

The Anthropic Java SDK picks the pause itself when it retries. If the response has a `retry-after` header, the SDK waits as long as that header says. Otherwise it uses a short exponential backoff, meaning waits that grow from one attempt to the next. A 429 is among the errors it retries, up to two times by default, so the hand-made schedule is unnecessary for those attempts.

If a call still fails, the app can catch `AnthropicServiceException` and call `e.headers().values("retry-after")` to see that header's values as a list.